**Q: We don't run device management software on our developers' laptops. Does that mean we can't push a company-wide Claude Code configuration?**

You still can. Claude Code has a feature called server managed settings, and it requires no MDM (mobile device management). From one admin panel, admins set three kinds of configuration for the whole organization: tool permissions, file access and MCP (Model Context Protocol) servers. If a developer adds rules of their own, the managed rules set in that panel take precedence over them.